**Q: We're between projects and don't need the weekly Claude Tag digest right now. I'm hesitant to turn it off in case it's a pain to get back. Also, can only the creator stop it?**

Anyone in the channel can stop it. The digest runs as a routine, a task Claude Tag repeats on a schedule, and you stop a routine by naming it in the channel. Getting it back is quick: one message sets it up again later. If you aren't sure which routines exist, ask Claude to list the channel's routines first. Left alone, the digest keeps posting until someone changes or pauses it.